An ecologist asks an AI how to improve his sampling plan and gets advice that could apply to any field study. The next day he opens a new session and has to explain his project again. AI Fluency for Scientists, a beta course on Claude Academy, names the cause: AIs tend to give generic answers unless they have context about the user's work. Its part titled "Give AI the context and goals it needs" shows what an AI needs to know to be helpful and how to make that context persist between sessions. By the end of it he should have an AI that already knows his research, his methods and his goals, plus five experiments to try with it.